A contributor moves code from one of the examples into the core `Anthropic` project of Anthropic's C# SDK (anthropics/anthropic-sdk-csharp) and wonders whether every project shares the same compiler settings.

Some settings are shared and some are not, says the repository's CLAUDE.md. Throughout `src/`, warnings are errors and nullable reference types are on. Other settings, namely target frameworks, `LangVersion` and `ImplicitUsings`, come from `src/Directory.Build.props`, but several projects override them. `ImplicitUsings` is the guide's own example, and it matters for her move: it is off in `Anthropic` but on in most platform packages and in the examples. The advice is to follow the project you're in rather than assuming, so she checks the destination project's settings first.